**Q: We have one site on Plex and another on Epicor Kinetic. Someone mentioned an MCP for Epicor. What does Claude for Manufacturing say about these two?**

The known-systems registry in the plugin's `custom-connector` skill rates both at Tier 3 of its access ladder, each with a REST API. Plex, which covers ERP and MES, is cloud-native and so usually straightforward. For Epicor Kinetic the registry does note a "Tier 2 seen" candidate, a CData community MCP. It needs a paid CData JDBC driver and runs over local `stdio`. The registry lists it as something to evaluate against the Tier 2 checklist, not as a server to trust on the strength of that mention.